A recipe site wants a short intro for each dish in its catalog. The developer's script fires calls to Claude through a hand-built queue that throttles itself and must stay running for hours.

Claude's Message Batches API replaces that queue with one submission, processed asynchronously at 50% of standard prices. In the TypeScript SDK (`@anthropic-ai/sdk`), each entry pairs a `custom_id`, the developer's own label, with `params`, the Messages API parameters:

```typescript
import Anthropic from "@anthropic-ai/sdk";

const client = new Anthropic();

const messageBatch = await client.messages.batches.create({
  requests: [
    {
      custom_id: "recipe-1",
      params: {
        model: "claude-opus-5-6",
        max_tokens: 16000,
        messages: [
          { role: "user", content: "Write an intro for mushroom risotto" },
        ],
      },
    },
  ],
});

console.log(messageBatch.id, messageBatch.processing_status);
```

The call returns a batch object. Its `id` is what later calls use to check on the batch or fetch results, and `processing_status` reports its current state.